Keeping developers in a flow state and cutting context switching is the benefit that Anthropic's case study on Palo Alto Networks attributes to putting development, explanation and debugging tools into the IDE. At the time, the company matched models to tasks. Complex work in IDE code chat, like explaining architecture or generating complex code, went to Claude 3.5 Sonnet, while real-time code completion went to Claude 3.5 Haiku.